Ussama Baggili, a PwC partner, was asked in Anthropic's customer Q&A what comes next for Claude Code at the firm. He answered that the idea was becoming global. The open question, as he framed it, was how to keep it going, take it across all of PwC's offerings for the firm's 400,000 people, and repeat the success PwC was witnessing in the US.